A newly installed machine that breaks down has no past work orders of its own to draw on, yet a diagnosis can still proceed. Two substitutes are available: the manufacturer's manual and the sibling assets that share the machine's model. The output has to say which one was relied on. This fallback is an instruction given to Claude by the breakdown-diagnosis skill, found in the Claude for Manufacturing plugin from Anthropic.